**Q: Can I skip choosing a distro in Claude Code Desktop and just browse to a `\\wsl.localhost\...` path? Or does that leave me with a Windows session reading Linux files over the network?**

You can browse to it, and you won't be left on the Windows side. In Claude Code Desktop on Windows, opening a `\\wsl.localhost\...` folder from the normal folder picker reopens the folder inside the WSL distribution it belongs to. A session inside the distribution runs its Claude Code process, tools, and git there, which avoids the slow network filesystem and broken file watching you'd get from Windows. The usual WSL session requirements still apply: Windows 10 or 11, WSL 2 (not WSL 1), and `git` installed inside the distribution.